**I'd love to try the assistant-ui spreadsheet analyst, but setup steps usually trip me up. Can Claude do the guiding?**

It can. The assistant-ui × Claude Managed Agents quickstart in the anthropics/claude-quickstarts repository offers a guided route that starts with three commands:

```bash
cd managed-agents/assistant-ui
npm install
claude
```

Once Claude is running, ask it: "walk me through setting this up." Claude reads the project's `skill.md`, a file that holds the setup walkthrough, the gotchas and debugging notes, and drives the whole setup from there. The quickstart also documents a by-hand alternative that uses `ant auth login`, `ant apply agents environments` and `npm run dev`.